**Specification: a worker agent that other agents can reuse**

A platform team maintains a license-checker agent in Claude Managed Agents (beta). Other teams put it in a coordinator's roster or list it in `workflows.predefined_agents`, where a dynamic workflow run (many agents driven by a workflow the session's agent writes) can use it. These requirements keep it usable.

**R1. It has no `multiagent` block.** Setting `multiagent` on the checker, of either type, would bar it from every other agent's roster and from every other agent's `workflows.predefined_agents`.

**R2. No custom tool name starts with `ant__`.** Such a tool on the checker would cause a 400 on each new session whose agent rosters or lists it. The same refusal applies when the session's own agent has one after overrides. Sessions already open would continue. The checker would also accept only an update whose `tools` contain no `ant__` name. A team whose own agent has such a tool must rename or remove it in the update that turns workflows on.

**R3. Its configuration is complete.** Inside a run, a listed agent uses its own configuration, exactly as when a coordinator delegates to it from a roster. Its model, system prompt and tools must be sufficient for the job.

**When a team can skip the checker.** A workflow can define an agent instead. That agent takes its system prompt from the workflow, runs on the session agent's model, and gets the session agent's `tools`, `mcp_servers` and skills with permission policies preserved. It gets all of them today, which the API doesn't guarantee. Teams that need a specific model or a maintained prompt should list the checker.